**Q: I assume Zoom Video SDK raw frames are reference counted. True, and what do the calls return?**

True. The `YUVRawDataI420` class in the Zoom Video SDK supports reference counting through three methods, as listed in the Windows raw capture guide of the partner-built Zoom plugin (anthropics/knowledge-work-plugins). `CanAddRef()` returns a `bool` that says whether a reference can be added. `AddRef()` adds the reference and also returns a `bool`. `Release()` releases a reference, and it returns an `int` rather than a `bool`. The guide uses them in that order: it checks `CanAddRef()`, calls `AddRef()` so the frame survives after the callback, and calls `Release()` once processing is finished.